**One cheap request to run before an A/B of prompts**

*My teammate insists on a "smoke case" before we tune our Claude app against its eval. What's it for? We already know everything runs.*

It tells you which model really answered. Send a single eval case through the runner and look at the `model` value in the Claude API response. The model name in your app's config records only what you asked for, so it can't serve as evidence. If the server silently substituted a different model, every baseline-versus-variant comparison in the hill-climb (the loop of running the eval, changing something and running it again) is invalid. Do this before round 1, when the check costs one case and no rounds have been spent on results you would have to discard.